# Kubernetes and Docker Compose compared: platform-specific upgrade risks in self-hosted Claude Managed Agents

Self-hosted Claude Managed Agents runs on Kubernetes or on Docker Compose, and an upgrade to 0.20.0 raises different concerns on each.

## Session files

On Kubernetes, the concern is loss. Releases 0.17.0 and earlier can delete files that a session still needs if `dispatcher.retentionDays` exceeds `0`, so the operator sets it to `0` and applies that to the old release before upgrading, using Argo CD or a similar tool where one is in place. When an agent has been paused, the value remains `0` until that agent's sessions have run again. From 0.16.0 or earlier, the upgrade can also permanently delete `/workspace` volumes belonging to sessions that were deleted or lost in a restore. Needed files must be copied while the old release runs.

On Docker Compose, the concern is disk space. After an upgrade from 0.16.0 or earlier, each session's `/workspace` usually stays for 7 idle days. A line in `.env` shortens that period:

```
CMA_SANDBOX_WORKSPACE_KEEP=3d
```

## Finding dependencies

Kubernetes clusters that preload images on nodes need `image.pullPolicy` set to `IfNotPresent` in every sandbox values file when upgrading from 0.16.0 or earlier. Without it, sandboxes don't start.

Compose stacks coming from 0.17.0 or earlier find that dotless hostnames, such as `proxy`, stop resolving. The fix depends on where the name appears:

- In an `issuer_url`, a vault credential, or a URL that an existing session uses, the name stays, because tokens and credentials depend on it. In `docker-compose.yml`, it's mapped to its address under `extra_hosts` for `cma-server` and for any `cma-egress` service.
- Any other dotless name for an outside host is replaced with the fully qualified name.